A department head skims to the end of a differentiated biology lesson with three questions: what early finishers do, why the levels were designed this way, and what happens tomorrow.

The closing sections of the science teacher plan in Anthropic's `k12-lesson-differentiation` skill answer them in order. The Anchor Activity is the same student-facing task printed on every worksheet, pulled in with `from_shared: anchor_activity`, plus one teacher-only line on when to deploy it. It must require the lesson's foregrounded SEP (science and engineering practice).

Next come "Why this works (1)" and "Why this works (2)", each giving one specific tier design choice and its reasoning. Both are required and cannot be dropped to meet the length budget of about 2,000 words. The plan ends with Next Steps, which says how to act on exit-ticket results.